**Agent teams feel like overkill for what I'm doing. What else does Claude Code have for parallel work?**

There are three alternatives to the experimental agent teams feature. Subagents are helper agents spawned within your session for research or verification, and they suit tasks that don't need inter-agent coordination. Cross-session messaging lets Claude pass findings between sessions that you run yourself. Git worktrees let you run multiple Claude Code sessions yourself, without automated team coordination. Pick subagents for lightweight delegation, cross-session messaging when your own sessions need to share findings, and worktrees for manual parallel sessions. Agent teams add coordination overhead and use significantly more tokens than a single session.